After testing a new Claude Code release against her university's LLM gateway, a research computing administrator sees no errors in the log. She is about to approve the upgrade on that evidence alone.

Three areas of Claude Code can change on upgrade without any error, and each has a setting that holds it steady. Feature-flag defaults, used by sessions that don't fetch flags from Anthropic, are held by the version pin: `requiredMaximumVersion` or `DISABLE_UPDATES`. Model capability assumptions for an unrecognized model ID are held by routing Anthropic model IDs at the gateway, adding a `modelOverrides` entry, or, on a cloud provider connection, declaring a pinned model's capabilities. The default model and aliases are held by `ANTHROPIC_DEFAULT_MODEL`, which needs Claude Code v2.1.236 or later, and by the `ANTHROPIC_DEFAULT_*_MODEL` variables. She reviews all three before approving.